The Lattice plugin for Claude, listed on the Claude marketplace, ends its list of 20 tools with four that are named for feedback, goals, grow competencies and one-on-ones. Each of those areas has one tool name, and they appear in this order:

```
find-feedback
list-goals-for-employees
list-grow-competencies-for-employees
find-one-on-ones
```